The owner of a small tailoring shop holds two Bajaj Finance loans, one of them a Flexi loan. Before ordering fabric for the wedding season, he wants to see how much he still owes and how much he could draw.

Both answers are available through the Bajaj Finance connector for Claude. It shows his active loans together with their status, EMI amounts (the instalments he pays) and outstanding dues. For the Flexi loan, it gives the loan details, including the available withdrawal limit. Among the connector's tools are `loan_summary`, `loan_dues` and `loan_flexi`. He signs in with his registered mobile number and asks Claude about each loan in plain words. Since the connector is read-only, it reports the withdrawal limit but does not make payments or change his account.